The demand-intake skill in Anthropic's claude-for-legal litigation-legal plugin asks what response window is reasonable given the claim, meaning how long the recipient of a demand letter has to comply. It offers common figures: 14 days for payment demands, 30 days for cure and 7 days for cease-and-desist. The skill adds a caveat that the contract or protocol may set the period instead.